An auction house's administrator left a signed-in browser on a hotel lobby computer. The servers look clean and no key has leaked, yet the developer proposes tearing down all four links between Claude and the company's internal tools, just in case.

The Claude Enterprise MCP tunnel response is narrower when only an Owner's account could be compromised. Each tunnel is checked first, and only a tunnel with an unknown certificate or token is archived. The later steps, such as revoking tokens and stopping the tunnel stack, are done only for an archived tunnel. If no tunnel has an unknown certificate or token, the Owner stops there and tells the engineer.

Archiving all four would be costly for the auction house: it is permanent, and the connectors must be added again with new URLs.